**Q: Claude Code gave me a plan for a small change, but it doesn't mention a file I know has to be updated. Should I accept it and fix that later?**

Hold off on accepting it. Tell Claude what it missed, then read the new plan it produces. Plan Mode in Claude Code returns a detailed plan without editing your source files, so this is the point at which to correct it.

Checking whether the plan names the files you expected is a good test to run before accepting. To practice, open a project you know well, run `claude`, press Shift + Tab until the status bar shows plan mode on, and ask for one small change you'd make anyway.